Adding a TSP account for a Zoom user calls for `POST /users/{userId}/tsp`, operation `userTSPCreate` in the Zoom Meetings API, while `GET` on that path lists the user's TSP accounts as `userTSPs`. One account is reached at `/users/{userId}/tsp/{tspId}`, where `GET` is the singular `userTSP`, `PATCH` is `userTSPUpdate` and `DELETE` is `userTSPDelete`. The partner-built Zoom plugin's `meetings.md` file in the anthropics/knowledge-work-plugins repository places all of them under the TSP tag.

```http
POST https://api.zoom.us/v2/users/{userId}/tsp
```